Serialization differences of three kinds pass the Claude API's preserved-thinking prefix check, which tests that the conversation before a replayed thinking block is unchanged. JSON keys may appear in another order, `1` may become `1.0`, and content sent as a string may be sent as a single text block with the same text. These two objects, for example, count as equal:

```json
{"city": "Oslo", "days": 1}
```

```json
{"days": 1.0, "city": "Oslo"}
```